The mockup for a furniture maker's workspace-tidying tool shows a toast reading "Deleted. Undo?" with a ten-second timer. The company is on Claude Enterprise, and the tool removes claude.ai chats, files, project documents and whole projects.

The Claude Compliance API has a delete endpoint for each of those four kinds, and it has nothing to put behind an undo button. Every successful delete is permanent, with no recovery window. A grace period has to live in the tool itself: hold the request until the timer ends, then send it with a Compliance Access Key that has the `delete:compliance_user_data` scope.

The confirmation text shouldn't promise that everything is gone either, because a delete does not always remove all related content. Deleting a chat, for example, leaves the code artifacts that Claude created in it, and those are removed separately with Delete code artifact.